A 403 status from the Claude API call `DELETE /v1/organizations/rbac_groups/{rbac_group_id}/members/{user_id}` may come with an endpoint-specific code in the body. For Remove RBAC Group Member, which removes a User from an RBAC Group and serves Claude Enterprise organizations only, the specific code tied to HTTP 403 is `sandbox_egress_restricted`, read from `error.details.error_code`. The general HTTP errors that any method can produce may also be returned by this endpoint.